**Q: Claude Code went down the wrong path, so I told it what was wrong. Three corrections later it keeps drifting back to the same bad idea. What should I be doing?**

Rewind instead of replying. Press Esc twice, or run `/rewind`, to step back to the point before the bad turn. Then write the prompt again with more specifics.

This usually works better than correcting in the thread because of what stays in context. When you reply with a correction, the wrong attempt is still part of the conversation, and later answers can anchor to it. That matches the drift you're describing. Stepping back to before the bad turn lets your rephrased prompt replace that attempt.